**Confirming that an MCP server works from a Claude chat**

A developer who has only called their MCP server with `curl` or Claude Code still has three open questions about a Claude chat. Does Claude connect to the server? Do the server's tools, such as `roll_dice`, appear in the tool list? Does a real call from a chat go through? All three are answered by testing the server in Claude as a custom connector, which is a server added to your own Claude account by its URL. A plain `localhost` address won't serve for this test.